**Workload Identity Federation in MCP tunnel setup**

Workload Identity Federation is the mechanism behind programmatic access, the recommended method for authenticating an MCP tunnel host to the Tunnels API on Claude Platform (research preview). Through it, the setup component (the container that provisions the deployment) fetches the tunnel token, generates a CA and a server certificate, and registers that CA with Anthropic. It works only on a host with an OIDC identity provider, for example a cloud VM metadata server or SPIFFE. Any other host follows the manual flow.